An on-call engineer at an online bookshop learns that the site's Zoom chat bot has stopped working, and she has a few minutes before a status call. She wants a quick checklist first and deeper reading afterwards.

The `build-zoom-virtual-agent` skill in the partner-built Zoom plugin for Claude (`anthropics/knowledge-work-plugins`) includes `RUNBOOK.md`, a 5-minute preflight and debugging checklist for Zoom Virtual Agent. That fits the time she has.

For further detail, the skill links six more files:

- `concepts/architecture-and-lifecycle.md`
- `scenarios/high-level-scenarios.md`
- `references/versioning-and-drift.md`
- `references/samples-validation.md`
- `references/environment-variables.md`
- `troubleshooting/common-drift-and-breaks.md`

These cover architecture and lifecycle, high-level scenarios, versioning and drift, samples validation, environment variables, and common drift and breaks. After the runbook, the troubleshooting file on common drift and breaks is the one whose subject matches a bot that used to work.